Server-side subscription durability in SEP-3415, the Model Context Protocol (MCP) Events Extension (created 2026-10-05, status Final), differs by delivery mode. Push is scoped to the connection, poll is per request, and webhook durability is coupled to the TTLs (time-to-live periods) that the server grants. Clients hold the canonical subscription list and rebuild server state by resubscribing. The trade-off is that no server-side "list all subscriptions" exists without enumeration per principal.